**`memory_store`: the only resource type for self-hosted sessions**

`memory_store` is the sole resource type that a Claude Managed Agents session on a self-hosted environment accepts. It refers to a memory store, a beta collection of text documents that persists across sessions. Attachment is identical to cloud sessions: list the store in `resources` when creating the session. Two platforms are excluded. On Claude Platform on AWS, sessions on self-hosted environments can't attach memory stores, and on Claude Models on Google Cloud (Anthropic managed), memory stores aren't supported for such sessions.